**Tidying and restoring sessions in VS Code**

Giving a Claude Code conversation a new name or putting it in the archive starts the same way in the VS Code extension: point at it in the sessions list, then click the rename or archive icon that appears. Bringing an archived session back takes a few more steps. Filters must be off first, since archived sessions don't appear while one is on. Then expand **Archived sessions**, hover over the entry, and click **Unarchive session**.